**We've got long cached conversations using an older version of a server tool. Can I bump the version partway through and keep the prompt cache?**

Yes, in beta on the Claude API. On September 22, 2026, the `inline-tools-2026-09-15` beta header made it possible to define tools inside a mid-conversation system message. You put the tool's full definition in a `tool_addition` block there and leave the `tools` parameter alone, so the prompt cache isn't invalidated. Moving a server tool to a newer version is one of three uses. The other two are adding a tool and changing an existing tool's schema. The same header also covers adding and removing tools by reference.